**A `null` `workspace_id` on Claude Admin API keys**

`workspace_id` on an API key, in Claude API version `2023-06-01`, is `null` in two cases: the key is scoped to the default workspace, or it is scoped to the organization. Version `2026-10-21` of the Admin API removes the field in favor of `scope`. Code that took `null` to mean the Default Workspace should compare `scope.workspace_id` with the Default Workspace's ID. To look up that ID, call List Workspaces with `include_default=true` and take the workspace named `"Default"`.